# True or false: five claims about Access Transparency coverage

Test each statement about Access Transparency, the Claude Platform feature that posts an `anthropic_access` event to the Compliance API Activity Feed when someone at Anthropic views covered data. EFS stands for Enterprise Frontier Safeguards. Enterprise Data Controls is in beta on Claude Platform.

**1. "Enabling EFS on our production workspace gives our staging workspace records too."**
False. EFS and Enterprise Data Controls activate Access Transparency per workspace. Staging gets no records from that change unless Access Transparency is on for the whole organization.

**2. "Recording may not be instant."**
True. Allow up to 2 hours from the time Access Transparency turns on for recording to start.

**3. "A view that happened this morning must be in the feed by tonight."**
False. An event can reach the feed as late as 2 business days after the access that it describes.

**4. "An empty result on Claude Platform also clears the data in our own bucket."**
False. Customer-owned storage currently has no Access Transparency record, so the empty result is silent about that data. What it does show, subject to the delivery delay, is no access by Anthropic personnel to anything that Access Transparency covers.

**5. "Offering EFS to our customers changes the rules in every organization we run."**
False. Different Access Transparency rules do apply when you offer EFS to customers, whether on Claude Platform, Claude Models on Google Cloud (Anthropic managed) or Claude Platform on AWS. They apply solely in the organization through which the customers' traffic passes.